**Q: I've been assuming the Bitmovin plugin for Claude is a single skill about the web player. Is that all that comes with it?**

No, the Bitmovin plugin's listing in the Claude marketplace shows six skills:

- `bitmovin`, the hub skill for Bitmovin video infrastructure
- `bitmovin-encoding-live`, for creating and starting a live encoding
- `bitmovin-encoding-vod`, for creating and starting a VOD (video on demand) encoding
- `bitmovin-observability-ad-report`, a snapshot-style ad operations report for a Bitmovin Analytics license
- `bitmovin-observability-collector-integration`, for adding the Observability (Analytics) collector to a video player
- `bitmovin-observability-root-cause-analysis`, for explaining why a video QoE (quality of experience) metric moved

That makes one hub skill, two encoding skills and three observability skills.